**Protecting customer details while building brand voice guidelines**

Customer names and contact information are to be removed from every example that goes into brand voice guidelines. Company names that appear in transcript excerpts are anonymized when that is requested, and any sensitive information found during processing is flagged. These rules hold from the start of the generation workflow to its end, not just when the output is produced. They are the privacy and security instructions that Claude receives from the guideline-generation skill of Tribe AI's Brand Voice plugin.